Success has two signs for an Idira Secure Workload Access (SWA) workload whose identity token is written to a file by spiffe-helper. First, run a Claude API call in the place where the workload runs and get an answer from Claude. Second, find a successful Workload Identity Federation exchange recorded in the Claude Console. An answer with no recorded exchange means the SDK used another credential. The record is on the **Authentication events** tab at `platform.claude.com/keys/workload-identity?tab=history`.